A maintainer inherits a desktop-automation service whose code sends every click and screenshot through one tool and switches on a parameter. He wants to know what generation of design this is and whether he can swap in any model he likes.

The code follows the earlier dated versions of Anthropic's computer use tool: API types `computer_20241022` through `computer_20251124`, shown as `computer_use_*` entries in the sidebar of the Anthropic Computer Use Demo (anthropics/claude-quickstarts). These keep a single `computer` tool with an `action` parameter and their respective beta headers. The newer `computer_toolset_20260801` instead has one member tool per action. Models are not freely interchangeable: the demo's README says a model supports either the toolset or the earlier dated versions it was trained with. He should check each model's supported versions at https://docs.claude.com/en/docs/agents-and-tools/computer-use.